**Why a Claude Tag rule event says 3 instead of listing paths**

*My domain entry has three path patterns, and the event only gives me the number. Is the list in some other event?*

No other rule event has it. Claude Tag's rule events in the Activity Feed report a domain entry's path patterns as a count, in `path_pattern_count`, and none of them holds the text of a path pattern or a path prefix. Credential events leave that text out as well. The count tells you when patterns were added or removed on net: going from 3 to 4 between events with the same `rule_id` means one more pattern. For the wording, read the domain entry with the Claude Tag API, a beta available only to Claude Enterprise organizations.